`usage.iterations` lists the token counts of an on-demand compaction call, in an entry whose `type` is `"compaction"`. On-demand compaction is the Claude API beta (header `compact-2026-09-04`) that summarizes a conversation at the application's request. An example response from `claude-opus-5-6`, summarizing a three-message chat, reports:

```json
"usage": {
  "input_tokens": 0,
  "output_tokens": 0,
  "iterations": [{ "type": "compaction", "input_tokens": 144, "output_tokens": 276 }]
}
```

The top-level counters are both 0 in this example, while the entry shows 144 tokens in and 276 out.